# Case study: SSH works in Git Bash but not in Claude Desktop

A developer's Windows laptop is set up so that the OpenSSH client of Git for Windows makes Claude Desktop's SSH remote session connections. Machine policy names the client in `sshClientPath` and sets `sshTransport` to `system-openssh`. He reaches `build01.corp.example.com` from Git Bash, yet Claude Desktop can't connect.

**First failure.** The app shows the card "Ask your IT team to fix the configured SSH program", which appears when the named client misses one of Claude Desktop's conditions. The technician selects **View details** and reads the `Claude needs:` line. Had that line been missing, or named only Microsoft's OpenSSH, she would have turned to `ssh.log` in the logs directory. She corrects the unmet condition.

**Why nothing took over.** The developer expected Claude Desktop's built-in SSH client to act as a fallback. With `system-openssh` and a named client, that happens in just two situations: the file exists but Windows refuses to start it, or the file exists but gives no answer when Claude Desktop tests it. An unmet condition isn't one of them.

**Second failure.** Now the client runs, but the developer's key isn't found. For Claude Desktop, a non-Microsoft client uses the `.ssh` folder of the Windows profile, while his Git Bash uses another folder. His key and the host's `known_hosts` entry exist only in the Git Bash folder, so they need to be in the profile's `.ssh` folder too.

**One more check.** The organization keeps system-wide SSH settings in `%ProgramData%\ssh`. Git's client doesn't read that folder, so the technician places the settings in `etc\ssh` under Git's folder. A per-user copy of Git for Windows uses the same file locations.